An open-source font foundry keeps its typefaces on GitHub and wants an agent to help with release chores. The developer has an MCP server URL but cannot see how the tool list knows which server to use.

In a Claude Managed Agents definition, the link is a shared name. The server is declared in `mcp_servers`, and an `mcp_toolset` entry grants access by repeating that `name` in `mcp_server_name`:

```json
{
  "name": "Release Agent",
  "model": "claude-opus-5-6",
  "mcp_servers": [{ "type": "url", "name": "github", "url": "https://mcp.example.com/github" }],
  "tools": [
    {
      "type": "mcp_toolset",
      "mcp_server_name": "github",
      "default_config": { "permission_policy": { "type": "auto" } }
    }
  ]
}
```

This example also sets the `auto` policy, where the server runs, denies or pauses each call. Calls to the third-party service can then run unreviewed. MCP toolsets default to `always_ask`, which is the setting to keep unless the user asks for fewer approvals.